A developer writing a secure-coding tutor in Python sends questions to `claude-opus-5-5`. If one is declined, she wants `claude-opus-4-8` to get a try, with as little code as possible.

Client-side fallback does this in the client constructor. It is a beta SDK middleware, code that runs around each request, available on the Messages API. She imports `BetaRefusalFallbackMiddleware`, hands it a list holding the fallback models, and passes it in `middleware`. The request itself names the first model as usual and goes through the beta method.

```python
from anthropic import Anthropic, BetaRefusalFallbackMiddleware

client = Anthropic(
    middleware=[BetaRefusalFallbackMiddleware([{"model": "claude-opus-4-8"}])],
)

response = client.beta.messages.create(
    model="claude-opus-5-5",
    max_tokens=1024,
    messages=[{"role": "user", "content": "How do I prevent buffer overflows in C?"}],
)
print("Served by", response.model)
```

Each list entry is a dictionary with a `model` key, and `response.model` shows which model served the request.